Organization-level attribution is how Anthropic handles a Claude API call: each request is tied to the organization that made it. The same attribution covers requests from end customers, meaning the customers who use Claude through that organization's product or platform. Whether the product shows the name Claude makes no difference. A developer buying resold API access through a gateway and an app user chatting with a support bot both generate requests that arrive under the organization operating the product.